**Getting encoded marketplace JSON without writing it by hand**

An administrator of Claude Desktop on 3P who wants a plugin marketplace entry validated and its JSON encoded can let a form do both jobs. That form lives in the in-app configuration window. After opening **Plugins** there, the administrator picks an entry type, which is **GitHub repo**, **Git URL**, **Marketplace URL**, or **Blank**. Those four choices appear in the menu behind the **Add marketplace** button.